# How to test that an MCP App opens in the side panel automatically

An MCP App server asks Claude to open a view (one rendered instance of the app's UI) in the side panel by setting `preferredDisplayMode` to `fullscreen` on its `ui://` resource. Your own actions while testing can keep the view in the conversation, so control for them. These steps apply to Claude on the web and Claude Desktop.

1. **Confirm the mode names.** Use only values that the MCP Apps SDK defines: `inline`, `fullscreen`, and `pip`. There is no `sidebar` value, and Claude reports a view in the side panel as `fullscreen`.
2. **Let the panel open.** Widen the window and use a conversation that has the side panel. A narrow window, or a conversation without the panel, leaves the view inline.
3. **Run the baseline.** With nothing else in the panel, have Claude call your tool and check where the view appears.
4. **Close the panel while it shows your view.** Trigger another tool call in the same conversation, and expect the new view to stay inline.
5. **Reset.** Reload the page, or open any of your connector's views with the expand button, the icon above an inline view. After either action, the earlier close stops counting.
6. **Repeat with tabs.** Where the panel presents views as tabs, close the last tab that belongs to your connector's views. Claude treats that as the user closing your view, so later views stay in that conversation until one of the resets in step 5.
7. **Narrow the window and call the tool again.** Check that the inline layout is usable when the panel can't open.